**A Beta badge or missing Connect tokens section on a tunnel page**

Seeing a **Beta** badge or a **Beta token** on an MCP tunnel's page in claude.ai, or finding no **Connect tokens** section there, means the tunnel is a research preview tunnel. Check its release before attempting Claude Enterprise setup repairs. Release 3.0.0 is the minimum for those repair instructions. Below 3.0.0, there are two routes instead: the upgrade from research preview, or help from your Anthropic account team.